When brand guidelines generated by Tribe AI's Brand Voice plugin for Claude Cowork contain an ambiguity, the team receives a proposed answer along with it. The guideline template's usage notes require an agent recommendation, meaning a suggested resolution, in every such entry. That recommendation sits between a description of the ambiguity that was found and a statement of the specific decision needed from the team. Entries with these three fields are the template's open questions, listed under "Open Questions for Team Discussion".